"It's my team, so why am I being asked about a lawyer?" A software engineering director, configured as a non-lawyer, has just run a planned dismissal through Claude and been asked whether an attorney reviewed it.

The question comes from a gate in the termination-review skill, part of Anthropic's employment-legal plugin, and the skill states its reason at the start of that message: "Terminating an employee has legal consequences — wrongful-termination, discrimination, retaliation, and wage-law claims all trace back to how this decision is structured."

Because the skill ties all four kinds of claim to the structure of the decision, it places the attorney check before any "Go" recommendation. The director can answer yes if an attorney has reviewed the termination, and the review continues. If not, Claude gives her a brief to bring to one.